ToolUniverse is a plugin that appears in the Claude marketplace, the part of claude.com where plugins for Claude are listed. Its listing sums the plugin up in a single line: "Democratizing AI scientists with ToolUniverse." That sentence is the listing's own tagline, and it presents the plugin's aim as making AI scientists more widely available. The page sits at claude.com/marketplace/plugins/tooluniverse.